**Is the Claude Tag Asana connector an MCP server?**

*I've wired up MCP servers before, and I also have personal connectors in my own claude.ai account. Which of those is the Asana connector in Claude Tag?*

Neither one. The Asana connector for Claude Tag makes calls to Asana's HTTP API. It is not an MCP (Model Context Protocol) server, and it is also separate from the personal connectors that a member adds in claude.ai. It is added under Organization settings > Claude Tag > Claude's connectors, using Claude's own Asana personal access token. To teach Claude how to call that HTTP API, pair the connector with the Asana plugin from Anthropic's plugin marketplace.